**Printing sandbox output from Claude's code execution tool**

*Q: Code execution call works. Where's the stdout? Python SDK.*

A: It's in `block.content.stdout` on the block whose type is `bash_code_execution_tool_result`. Code execution is a server tool, so Anthropic runs the sandbox and the output is already in the response. Iterate over `response.content` and branch on `block.type`:

```python
import anthropic

client = anthropic.Anthropic()

response = client.messages.create(
    model="claude-opus-5",
    max_tokens=1024,
    tools=[{"type": "code_execution_20260120", "name": "code_execution"}],
    messages=[{"role": "user", "content": "Compute the mean of [3, 5, 7, 9]"}],
)

for block in response.content:
    if block.type == "server_tool_use":
        print(block.name, block.input)
    elif block.type == "bash_code_execution_tool_result":
        print(block.content.stdout)
    elif block.type == "text":
        print(block.text)
```

The `server_tool_use` branch shows the call Claude made, through `block.name` and `block.input`, and the `text` branch gives Claude's answer in `block.text`.